Someone who has only a LinkedIn URL, only an email address, or a name plus a company can use that as the starting point for finding a contact's details in Claude. The results can include emails, direct dials and mobile numbers. This is the "Email finder and phone lookup" capability of Lusha, a B2B contact plugin in the Claude marketplace.